To say which agent runs and in which environment, the Field monitor quickstart's deployment YAML for Claude Managed Agents points to other files by relative path, using the `agent` and `environment_id` fields:

```yaml
agent: "./agent.md"
environment_id: "./environment.yaml"
```

Five more fields complete the file: `name`, `vault_ids`, `initial_events`, `schedule` and `budget`. The deployment's `name` is "Weekly field digest".